**Merge into existing** is an option in Cowork that is available when a project being imported has the same name as a project the user already has. Choosing it moves the imported project's sessions into the user's project. If the import came with a description, that text is placed below the existing description. One exception applies: a ready-made project supplied by the user's organization keeps its own description.